**Planning ahead so Claude Opus 4.8 still thinks as a fallback**

*Designing our Claude Opus 5 requests now. If I later redeem credit on Opus 4.8, is there anything I must set up front?*

Yes, set thinking explicitly on the very first request if you want it on the retry:

```json
"thinking": {"type": "adaptive"}
```

Claude Opus 4.8 runs without thinking when the request has no `thinking` field. You can't repair that at retry time when a fallback credit token is involved, because adding the field only on the retry fails the token's match against the refused request. Send `{"type": "adaptive"}` on the original request and again on the retry. The match then holds on that field, and Opus 4.8 keeps thinking.